Kwame is making a folder-style browser for the documents that his game studio's agent has saved. Opening the projects folder floods the panel with every nested file, and he has been splitting paths on slashes to rebuild the top level himself.

The `depth` query parameter of List Memories handles this. List Memories is the beta Claude API endpoint that lists memories, the text documents in a memory store. `depth` sets how far below `path_prefix` the listing goes. Its default, `0`, returns every memory below the prefix, which explains the flood. The maximum, `1`, returns only direct children and groups deeper memories into `memory_prefix` items, which are directory markers.

```bash
curl "https://api.anthropic.com/v1/memory_stores/$MEMORY_STORE_ID/memories?path_prefix=/projects/&depth=1" \
    -H 'anthropic-version: 2026-10-21' \
    -H 'anthropic-beta: agent-memory-2026-07-22' \
    -H "Authorization: Bearer $ANTHROPIC_API_KEY"
```

Two levels at once isn't an option, because `depth` stops at `1`.